**What does "fine-grained tool streaming" in the Claude API buy me, and who is it for?**

It's for latency-sensitive applications whose tools take large arguments. In standard streaming, the API buffers and validates each parameter value of a tool call before sending it to you. Fine-grained tool streaming, a stable feature, skips both steps and passes the tool's input to your client while Claude is still generating it. The gain is a shorter wait for the first fragment of a big parameter, such as a document or a block of code. The cost is that nobody has checked the JSON, so what you receive may be partial or invalid, and your parsing code has to allow for that.